An agent asked to refactor a module does not have to fetch the project first. In Claude Managed Agents (beta), the clone is placed in the session container while the session initializes, ahead of the agent's first action. Reading, editing, committing and pushing are then done through `bash` with `git`. A repeat session on that repository starts faster thanks to caching. All of this comes from attaching a `github_repository` resource to the session.